A build engineer added `echo` lines to each of his Claude Code hooks just to learn when they start. He would prefer a central record, provided it covers the moments he uses.

Claude Code's OpenTelemetry event `claude_code.hook_execution_start` is logged when one or more hooks begin executing for any of these hook events:

* Tool calls: `PreToolUse`, `PostToolUse`, `PostToolUseFailure`, `PostToolBatch`, `PermissionRequest`, `PermissionDenied`
* Prompts and turns: `UserPromptSubmit`, `UserPromptExpansion`, `PreSkillShellCommand`, `Stop`
* Subagents and tasks: `SubagentStart`, `SubagentStop`, `TaskCreated`, `TaskCompleted`, `TeammateIdle`
* Sessions and models: `SessionStart`, `Setup`, `PreModelSwitch`, `PostModelSwitch`

He should compare his hooks with this list. Those attached to a listed event show up in his log backend with the event type in the `hook_event` attribute, so their `echo` lines can go.